Genetic disorders such as muscular dystrophy and cystic fibrosis are individually rare but collectively affect about one in every 17 Australians, according to Professor Daniel MacArthur of the Centre for Population Genomics. He explained to Anthropic that each is caused by just one or two genetic changes somewhere in an individual's genome. Genetic diagnosis means finding those changes among the millions of DNA differences present in every person's genome.